An HR coordinator at a university has finished answering questions about a lab technician's absence. He wants to know how he can tell that it was recorded, and whether he will be shown the next date to watch.

The log-leave skill in the employment-legal plugin, part of Anthropic's claude-for-legal repository, ends by having Claude confirm in a single line once the entry is written to the leave register. The template reads:

> "Logged. [Employee/Role] — [Leave type] — [Jurisdiction] — started [date]. First deadline: [what it is and when]. Leave tracker will alert automatically."

The confirmation gives him the employee or role, the leave type, the jurisdiction and the start date, which he can check against what he supplied. It also states what the first deadline is and when it falls, and it notes that the leave tracker will alert automatically.